**Q: Wouldn't the server pause a schedule that keeps erroring? Ours on self-hosted Claude Managed Agents isn't paused, so I ruled out errors as the reason we get no sessions.**

Don't rule them out. A scheduled deployment can remain active while its runs report an error. In that state the schedule carries on, and each run fails until you fix what's being reported.

Pausing has specific triggers: something the deployment uses, such as an environment or a vault, is archived or missing, or an MCP server host is blocked. An active state therefore says little about whether runs succeed.

Whenever a scheduled deployment stops starting sessions, open its runs first. If it's active and they show an error, fix that error.